Workspace creation is the moment to make the choice if your organization has a Legacy Zero Data Retention (ZDR) arrangement. Start a new workspace and, as you create it, select the card named **Enterprise Frontier Safeguards**. Converting a workspace that already sits on **Legacy ZDR** doesn't work, because the Claude Console won't let you select that card for it. This applies when setting up the feature, which is in beta, on Claude Models on Google Cloud (Anthropic managed).